# Code Mode in Claude Code 2.1.329

In Code Mode, Claude Code runs scripts that make tool calls. Version 2.1.329, released November 19, 2026, changed when the mode can start, which scripts it accepts and how it treats failing hooks.

**When it starts.** The release added support for turning Code Mode on while OpenTelemetry events and metrics are enabled, and each tool call that the code makes sends its events. Tracing remained the exception: with tracing on, Code Mode stays off. The mode also began to start when telemetry, nonessential traffic or feature flags are turned off. An administrator who does not want it can keep it off in managed settings.

**Which scripts it runs.** One rule tightened and another loosened. A script's read of a line range larger than 256 MiB became a refused operation, because such a read could use gigabytes of memory; the same change fixed reads of very long lines timing out. A script that declares its own `log`, `preview` or `sleep`, which earlier versions refused, was allowed to run.

**How it treats hook errors.** A PreToolUse hook checks a tool call before the call goes ahead. As of 2.1.329, a PreToolUse hook that errors no longer refuses a script's tool call, which matches the behavior outside Code Mode. A command, HTTP or MCP tool hook that must refuse in that case needs this setting:

```
"onFailure": "block"
```

To see whether an installation includes these changes, check its version:

```
claude --version
```